Building a dashboard of storage activity for a Claude-powered real-estate listing writer, a data engineer wants each Anthropic session grouped by what it was for. The first draft guesses from the folder touched.

Guessing is not needed. Each role in the Enterprise Frontier Safeguards (EFS) CloudFormation template for a customer-held Amazon S3 bucket can be assumed only with an `sts:SourceIdentity`, a label that names the purpose:

- The ingest role requires `anthropic-efs-ingest`.
- The read role requires `anthropic-efs-read`.
- The media erasure role requires `anthropic-efs-purge`.
- The verify role requires `anthropic-efs-verify`.
- The maintenance role accepts `anthropic-efs-maint-manifest`, `anthropic-efs-maint-rewrite`, `anthropic-efs-maint-reclaim` or `anthropic-efs-maint-backstop`.

A mapping table should note that media erasure uses `purge`, unlike its role name, and that maintenance has four labels. With CloudTrail data events turned on for the bucket, an event names the role and its source identity. Lifecycle expiry does not appear in those events.